A bank outside the United States can't be linked to Claude, a Claude data export won't yet include the saved finance dashboard, and Claude Duet doesn't offer the finance feature at all. All three are current limitations of one feature: Personal Finance, which lets people on Pro, Max and Ultra plans in the US link bank, credit card, loan and investment accounts to Claude while it is in beta.